# Worked example: which client is charged for a Code session?

A consultant uses Claude Desktop on 3P, version 20.12914.0, where the administrator has defined a usage tag (beta) named `client`. A usage tag is a label that users fill in so that cost can be attributed. She created two projects and filled in the tag at creation: one has `client` set to Acme and the folder `work`, and the other has `client` set to Globex and the folder `work/globex`. She can review either value in the **Tags** section of the project's page. Everything within a project gets that project's tags and can't have others.

The export is set up, so the collector receives the value as the attribute `claude.project.client`. These are the project tags her Code sessions receive:

| Where the session runs | Project tag in telemetry |
| - | - |
| On her computer in `work/notes`, which belongs only to the Acme project | Acme |
| On her computer in `work/globex`, which belongs to both projects | Globex, because its folder is nearest |
| On her computer in `work/notes` after the Acme project is archived | None, because archived projects give no tags |
| Over SSH or in WSL | None, because the session gets only its own tags |

Two variations change the second row. Had both projects been given the same folder, the session would get neither project's tags. On a version before 20.12914.0, a folder belonging to two projects always yields neither project's tags.

To total the cost per client, the administrator sums the `claude_code.cost.usage` metric by `claude.project.client`. Tags set directly on a chat or session arrive under that same attribute name.